Login, sign-up and permission pages for connector sign-up with Claude (beta) can't count on a full-size window. They might open in a small browser window or in a phone's browser. Check each one at that size, including the Claude sign-in button on the login page and the client name, `redirect_uri` host, account email address and allow button on the permission screen.